Two totals exist for last night's eval of an alt-text generator for e-commerce photos: one from the eval harness's cost ledger and one recomputed the way the Claude API bills. They disagree noticeably, and the engineer suspects a bug.

It may be an accounting difference. The API bills from exact token counts at the cache breakpoints, while a harness may count cache reads and writes another way, so the same run can report materially different costs. In one measured migration, a 43% reduction against the old-model baseline on the harness ledger became about 40% once both arms were re-priced under API billing. The engineer should label each model-and-effort configuration with its billing basis and compare configurations as ratios on one shared basis, which is more robust. Before quoting an absolute cost, she checks how the ledger prices cache reads and writes.